An Inference hooks integration is, in practice, the AI security server: the HTTPS service that Anthropic calls for an allow or deny verdict in a Claude Enterprise organization. Developing one involves four areas: the request and verdict schemas, signature verification, operational semantics, and integration patterns. For signature verification, each request is signed according to the Standard Webhooks specification once the organization generates its signing secret, so the server can confirm that the request came from Anthropic.